**Letting sandboxed commands clone or create git repositories in Claude Code**

Some tasks need Claude Code to clone a repository into the project folder or start a new repository there while its commands are sandboxed. On macOS, the Claude Code 2.1.346 release of December 11, 2026 provided a switch for this case. It covers both cloning and creating git repositories, and it applies to locations inside the project. The setting to turn on is `sandbox.allowNewRepositories`.